The component support table on claude.com shows which plugin components load outside Claude Code, specifically on claude.ai and in Cowork. An author should check it before submitting a plugin to Anthropic's directory, the catalog that users browse on claude.ai and in Cowork to add plugins and connectors, in order to see which parts of their own plugin load there.